**`DisableThread` and the matching flags in other SDKs**

`DisableThread: true` in Go's `BetaToolRunnerParams` makes the Claude SDK's beta tool runner work without a message thread. Message threads (beta) store the conversation on the server for a short time, and the runner uses one by default. Each SDK accepts the opt-out when the runner is created:

```text
Python:      tool_runner(..., thread=False)
TypeScript:  toolRunner({ ..., thread: false })
C#:          ToolRunner(parameters, tools, thread: false)
Go:          BetaToolRunnerParams{DisableThread: true}
Java:        ToolRunnerCreateParams.builder().thread(false)
PHP:         toolRunner(..., thread: false)
Ruby:        tool_runner(..., thread: false)
```